The "Share" button on a Claude artifact is where sharing begins. Open the artifact and click "Share." On Team and Enterprise plans, you can add people from your organization and pick an access level for each one, and Enterprise plans can add groups as well. Next, use the "Who has access" setting to choose who else can open the artifact. Finally, copy the link and send it to the people who need it.